Mateo reviews every edit that Claude proposes in VS Code, and he presses save by reflex whenever a file is in front of him. He wants to know what that reflex does when the tab in front of him is a proposed diff, the view of a change that Claude is asking to make.

In the Claude Code extension for VS Code, saving is a way to say yes. Claude Code 2.1.337, dated December 4, 2026, changed proposed diffs in two respects. Saving a diff accepts the edit, and no click inside the diff is needed first. The diff's Accept and Reject icons also show at once beside a Claude tab.

Mateo can approve a good change by saving it or by using Accept. For a change he does not want, he uses Reject and avoids saving, because the save would accept the edit.